**Two sessions edit the same preferences file**

Picture two Claude Managed Agents (beta) sessions sharing one memory store. The first runs in a self-hosted sandbox and rewrites a preferences file under `/mnt/memory/`. Before its worker syncs again, the second session's update to that file reaches the store on Anthropic's side. The first agent's text loses: its next sync replaces the local copy with the stored one, and a warning is logged. This is how `EnvironmentWorker` resolves every memory conflict, always in favor of the store.